**Decision guide: can a cache pre-warm match my thinking mode?**

On the Claude API, a request with `max_tokens: 0` writes the prompt cache ahead of real traffic without producing a reply. How well such a pre-warm works depends on which thinking mode the real requests use.

**Real requests use adaptive thinking.** Matching is possible. Give the pre-warm the same `thinking` and `effort` values as production. In the Python SDK, traffic sent with `thinking={"type": "adaptive"}` and `output_config={"effort": "high"}` calls for a warm request carrying exactly those two arguments.

**Real requests use extended thinking.** Extended thinking is the mode selected by `thinking.type: "enabled"`. Only Claude 4.6 and earlier models and Claude Mythos Preview accept it, so this branch concerns applications on those models alone. Matching is impossible here: pairing `max_tokens: 0` with `thinking.type: "enabled"` returns an `invalid_request_error`, so the warm call must go out without the setting that production uses.

**Does the unmatched pre-warm still pay off?** The answer turns on where the model places the thinking configuration in the rendered prompt, and Anthropic does not document that position for each model. Treat it as a measurement:

1. Send the `max_tokens: 0` request without `thinking.type: "enabled"`, with `cache_control` on the last block shared with real requests.
2. Send the first real extended-thinking request.
3. Inspect `cache_read_input_tokens` on that first real response, which shows whether the pre-warmed entry was read.

A pre-warm carries the normal cache-write charge. If the check shows no read, the application paid for a write that its extended-thinking traffic did not use.